**Code review: hardening a release-gate hook for Claude Code**

The pull request adds a PreToolUse hook, a script that Claude Code runs before a matching tool call, to gate MCP `release` tools.

Submitted entry in `.claude/settings.json`:

```json
{
  "hooks": {
    "PreToolUse": [
      {
        "matcher": "^mcp__.*__release$",
        "hooks": [
          { "type": "command",
            "command": "${CLAUDE_PROJECT_DIR}/.claude/hooks/release-gate.sh" }
        ]
      }
    ]
  }
}
```

Submitted opening of the bash script:

```bash
input=$(cat)
tool=$(jq -r '.tool_name' <<<"$input")
```

**Comment 1.** The matcher is right. It covers the `release` tool on every MCP server, so a new environment can't slip past the script.

**Comment 2.** Add `"args": []`, which makes Claude Code execute the script directly with no shell in between. Add `"onFailure": "block"` as well (Claude Code 2.1.295 or later), so that the release is blocked if the script can't start or times out:

```json
{ "type": "command",
  "command": "${CLAUDE_PROJECT_DIR}/.claude/hooks/release-gate.sh",
  "args": [],
  "onFailure": "block" }
```

**Comment 3.** The script file needs `chmod +x` to be executable.

**Comment 4.** A bare `jq` resolves through PATH, and its failure isn't handled. Use the absolute path, and exit 2, the code that blocks the call, whenever `jq` is absent or errors:

```bash
jq=/usr/bin/jq
fail() {
  echo "Release gate: jq failed, so this release is blocked. Tell the platform team." >&2
  exit 2
}
input=$(cat)
tool=$("$jq" -r '.tool_name' <<<"$input") || fail
```

**Comment 5.** Please record a remaining limit in the description. The absolute path rules out a substitute `jq` earlier on PATH, but the script still runs with the environment of the session that starts it. An engineer who alters that environment can change the gate's answer, up to allowing a production release.